**Worked Example: A Product Team's Questions for Enterpret in Claude**

Consider a product manager who has connected Enterpret to Claude and has just shipped a release. Enterpret in Claude is built for Product, CX (customer experience) and support teams, and its listing in the Claude marketplace says that no dashboards or query language are needed. The user simply asks. The sample questions below are illustrations, each matched to a use that the listing names.

1. "What are customers saying about the release?" This is measuring feedback after a product launch.
2. "What are the top complaints and feature requests?" Finding both is a named use.
3. "Why are customers leaving, and what is moving our NPS?" The listing describes this as uncovering churn reasons and NPS drivers. Churn means the loss of customers, and NPS is the Net Promoter Score.
4. "How has sentiment changed?" This corresponds to tracking sentiment trends.
5. "Which customer comments support this proposal?" Here the manager pulls customer evidence for a PRD (product requirements document) or for roadmap prioritization.

The material these questions address is the feedback unified in the manager's Enterpret customer context graph. It spans support tickets, sales call transcripts, app reviews, NPS and CSAT (customer satisfaction) surveys, and Slack.

For the fifth question in particular, one claim in the listing is relevant: every insight links back to the real customer conversations behind it. By that account, a finding cited in a PRD can be traced to what customers said.